A developer at a travel company set his LLM gateway to swap provider errors for a generic line, "Request could not be processed", sent with a `400`. Users of Claude Desktop on 3P rarely complain, so he assumes that the swap is harmless.

What he is seeing is a fallback. On models with preserved thinking, the provider can reject thinking blocks whose preceding content has changed. In Claude Desktop 18.19841.1 or later, if the gateway replaces that rejection with a `400` or `422` holding only the gateway's own text, the session can send the request two more times. When one of those requests succeeds, the user sees only the reply.

The fallback can't be relied on, because the session doesn't send the two extra requests in every case. His gateway should forward the provider's status code and error body unchanged, so that the session removes the earlier thinking blocks and retries.